**Q: One C++ codebase on the Zoom Meeting SDK, targeting Windows, macOS and Linux. I think I should wrap calls to Windows-only controllers in a `WIN32` preprocessor check. Is that the recommended approach?**

It is. The singleton hierarchy guide in the partner-built Zoom plugin, in Anthropic's knowledge-work-plugins repository, advises that cross-platform apps put `#if defined(WIN32)` guards around access to Windows-only controllers. The guide counts 20 such controllers, which are not available on other platforms, alongside 15 that work on Windows, macOS and Linux.

Q&A for webinars is one of the Windows-only features. With `meetingService` pointing to the `IMeetingService`, guarded access looks like this:

```cpp
#if defined(WIN32)
IMeetingQAController* qaCtrl = meetingService->GetMeetingQAController();
#endif
```

Apply the same guard to other Windows-only getters, such as `GetMeetingPollingController()` or `GetMeetingLiveStreamController()`.